A board-game café's reservation site is almost ready, and the developer pastes in addresses from a staff spreadsheet so colleagues can try logging in with Claude. One row reads `Name@Example.com`, another `name+test@example.com`, and there are twelve rows in all.

A new OAuth app for Sign in with Claude, which is in beta, starts in testing, where only people on its **Test users** list can sign in. That list holds up to 10 people, so twelve won't fit, and the app's creator is already a test user.

Each entry must equal the email address on the person's Claude account, ignoring letter case. `Name@Example.com` matches an account at `name@example.com`, but `name+test@example.com` is a different address and doesn't. Add entries on the **Settings** tab in the Claude Console, then click **Save changes**.